Raising or lowering Claude's token spend for a single call means editing one argument while the prompt stays as it is. The Python request below asks claude-opus-5-6 to work at `medium`:

```python
import anthropic

client = anthropic.Anthropic()

response = client.messages.create(
    model="claude-opus-5-6",
    max_tokens=16000,
    output_config={"effort": "medium"},
    messages=[{"role": "user", "content": "Recommend a deploy schedule for a small team."}],
)
```

That level is called effort, and the Claude Messages API receives it nested inside the `output_config` parameter. Each model is calibrated differently, and some models lack the `xhigh` or `max` levels.